# Pre-launch checklist: a large web review job in Claude Managed Agents

This checklist covers a Claude Managed Agents agent that must review hundreds of documents and consult web pages, in a cloud environment with `limited` networking.

- [ ] **Dynamic workflows are enabled.** This beta feature, which uses the `managed-agents-2026-04-01` header, lets the agent write a workflow: a program that runs many agents in phases and combines their results. The server carries it out in the background as a workflow run. The agent's configuration should contain:

  ```json
  {"multiagent": {"type": "multiagent_20261001", "workflows": {"type": "enabled"}}}
  ```

- [ ] **The system prompt says when to start a run,** and the client listens for `workflow_run.*` events on the session's event stream.

- [ ] **The URLs to fetch are not kept only in the system prompt.** A `web_fetch` call returns `url_not_in_prior_context` when the URL shows up solely in the system prompt, in Claude's own output, in an attached document, or in output from a tool such as `bash`, `read`, or an MCP tool.

- [ ] **The URLs are sent in the text of a `user.message` event.** As a guard against data exfiltration, `web_fetch` accepts only URLs that have already appeared in the session. User message text qualifies, as do `web_search` results and pages fetched earlier.

- [ ] **Every `allowed_domains` entry on an enabled web tool is within the environment's `allowed_hosts`.** Otherwise session creation returns a 400 error, as does a session update that adds such an entry. Add the host to `allowed_hosts` or delete the entry from `allowed_domains`.

- [ ] **Subdomains are accounted for.** Without a leading `*.`, an `allowed_hosts` entry matches a single exact host. The list `["example.com"]` does not cover `docs.example.com`.